**Timeline: One Transcription Run in the Zoom Plugin's Windows Example**

This sequence traces state and data through the Zoom Video SDK live transcription example for Windows, part of the partner-built Zoom plugin in Anthropic's knowledge-work-plugins repository. The example's `TranscriptionManager` class tracks whether transcription is running in a flag called `m_isTranscribing`.

**The start call returns.** The SDK's live transcription helper reports success from `startLiveTranscription()`, yet the flag stays as it was.

**Status reports arrive.** `ZoomVideoSDKLiveTranscription_Status_Connecting` only produces a log line. The flag becomes true on one status alone:

```cpp
case ZoomVideoSDKLiveTranscription_Status_Start:
    std::cout << "Transcription started" << std::endl;
    m_isTranscribing = true;
    break;
```

**With the helper in hand.** Languages are set by giving an `ILiveTranscriptionLanguage*` to the helper's `setSpokenLanguage(language)` or `setTranslationLanguage(language)`. On success the example prints the name returned by `getLTTLanguageName()`.

**A caption comes in.** The `ILiveTranscriptionMessageInfo*` is checked for null. The example reads the speaker with `getSpeaker()`, an `IZoomVideoSDKUser*` that provides `getUserName()`, and the text with `getMessageContent()`, a `const zchar_t*`. Both are null-checked before use. The time comes from `getTimeStamp()`.

**The caption is passed on.** Its values fill a `TranscriptionMessage` struct with the fields `speakerName`, `text`, `isFinal` and `timestamp`. The `isFinal` field is true when `info->getMessageType()` equals `ZoomVideoSDKLiveTranscriptionOperationType_Complete`. A `std::function` handler supplied by the user then receives the struct.

**Transcription ends.** Either of two events clears the flag: a successful `stopLiveTranscription()` call, or the status `ZoomVideoSDKLiveTranscription_Status_Stop`.